The harness setup for a Claude Fable 5.1 lead agent that continues while its subagents run has three parts:

- **Start tool:** the tool that launches a subagent returns immediately.
- **Result delivery:** each subagent's result goes back to the lead in a later `user` message once it is ready.
- **Wait tool:** a separate tool that the lead can call to wait for a result.

The lead agent is the model that delegates work in a coding agent, and the harness is the surrounding code that runs its tools.